Claude for PowerPoint asks the user to confirm before running any risky operation that Claude proposes. Each confirmation should be reviewed carefully, and this matters most when the file comes from an external source. Those files can contain prompt injections, meaning hidden instructions that try to trick the add-in into taking unintended actions.